**I want a bulleted list, not JSON. How do I control the format on Claude Opus 5.6?**

*On older Claude models I started the `assistant` turn with a dash so it kept going as a list.*

Starting the final `assistant` message is a prefill, which Claude Opus 5.6 rejects with a 400 error. For a format other than schema-following JSON, describe it in the system prompt, which is the Messages API request's `system` field. In Python:

```python
import anthropic

message = anthropic.Anthropic().messages.create(
    model="claude-opus-5-6",
    max_tokens=1024,
    system="Answer as a bulleted list, one item per line, each starting with a dash.",
    messages=[{"role": "user", "content": "Name three uses of LLMs."}],
)
```

An instruction doesn't guarantee the opening of the response the way a prefill did, so have your code check the text.